Developers of Zoom apps often ask in forums how to roll an app out to a whole company, how to let other users use it, and why nobody except the admin can use it. All three questions are covered by one document in the Zoom plugin for Claude, found under `partner-built/zoom-plugin` in the anthropics/knowledge-work-plugins repository on GitHub. That document is the use-case guide titled "Enterprise App Deployment (Account-Wide Install / Approval)".